**`fixedEffort:` versus a reasoning hint: which wins?**

*Some call sites in our app pass Foundation Models reasoning hints. If a teammate also sets `fixedEffort:` on the model, what does Claude get?*

The fixed value. In Claude for Foundation Models, the beta Swift package for Apple's OS 27 Foundation Models framework, `fixedEffort:` pins one Claude effort level for all requests and outranks the framework's per-request reasoning hints:

```swift
ClaudeLanguageModel(name: .opus5_5, auth: auth, fixedEffort: .xhigh)
```

(`auth` is your credential setting.) Check the model before pinning anything, because the level has to be one it accepts. Five levels exist: `low`, `medium`, `high`, `xhigh` and `max`. Each `ClaudeModel` declares which of them its model takes, and certain models accept no effort setting at all.